**My Claude Code subagent has `permissionMode: default`, yet it edited files without prompting me while my session was in `acceptEdits`. Bug?**

No, that is how it works. If the main conversation is in `acceptEdits`, `bypassPermissions` or auto mode, Claude Code disregards the `permissionMode` in the subagent's frontmatter and runs the subagent in the main conversation's mode. To have `default` (Manual mode) take effect, the main conversation has to be in `default` or `dontAsk` mode.

You may also meet the opposite surprise: a subagent prompting you while the main conversation is in `bypassPermissions`. Certain actions are never auto-approved by any mode, so check whether the subagent's tool call is one of them.